**I've been filing bug reports for years, and my sense is that a runnable exploit plus a fix beats pages of explanation. Does Anthropic's advice on vulnerability reports agree?**

It does. In "Preparing your security program for AI-accelerated offense," Anthropic recommends including a working reproduction, either a proof-of-concept the maintainer can run or a test case that fails, and calls that more credible than any amount of explanation. Anthropic also recommends attaching a proposed patch, specifically one you would accept if you were the maintainer. The patch demonstrates that you understand the codebase well enough to fix the problem in a way that fits the project's conventions. The same guidance still expects a plain-language statement of the bug and a walk through the code path alongside them.